The computer use tool, Claude's desktop control through screenshots, mouse and keyboard, lists 13 supported models from the Claude 5 generation. Fable contributes `claude-fable-5-2`, `claude-fable-5-1` and `claude-fable-5`. Mythos contributes `claude-mythos-5-2`, `claude-mythos-5-1` and `claude-mythos-5`. From Opus come `claude-opus-5-6`, `claude-opus-5-5` and `claude-opus-5`, from Sonnet `claude-sonnet-5-6`, `claude-sonnet-5-5` and `claude-sonnet-5`, and from Haiku `claude-haiku-5-5`. Which tool version is accepted varies by model.